**Someone warned me that an empty `predefined_agents` list always causes a 400 in Claude Managed Agents. True?**

That's overstated. In a `multiagent_20261001` config, the 400 comes from a combination: enabled `workflows` or `subagents` with `inline_agents` set to `{type: "disabled"}` and an empty `predefined_agents` list. This CreateAgent fragment fails:

```json
"multiagent": {
  "type": "multiagent_20261001",
  "subagents": {
    "type": "enabled",
    "predefined_agents": [],
    "inline_agents": { "type": "disabled" }
  }
}
```

`predefined_agents`, the roster of agents you name in advance, is optional. When `inline_agents` isn't specified it defaults to enabled, so an empty roster alone doesn't meet that error condition. To fix the example, remove the `inline_agents` line or add a roster entry such as `"agent_abc123"`. Managed Agents is in beta (header `managed-agents-2026-04-01`).